**Total beginner here. Someone handed me a session ID beginning with `cse_` and said I could fetch the conversation. What credentials and request do I need?**

That ID belongs to a remote (cloud) session, and the Compliance API returns its transcript from the messages endpoint. Send a GET with a Compliance Access Key in `x-api-key` and the version header:

```bash
curl --fail-with-body -sS \
  "https://api.anthropic.com/v1/compliance/apps/sessions/remote/cse_01WpQrStUvXyZaBcDeFgHjK6/messages" \
  -H "x-api-key: $ANTHROPIC_COMPLIANCE_ACCESS_KEY" \
  -H "anthropic-version: 2026-10-21"
```

Swap in your own session ID. Two conditions apply: the endpoint is available only to Claude Enterprise organizations (coverage of some products is in beta), and the key needs the `read:compliance_user_data` scope. An Admin API key (`sk-ant-admin01-...`) won't do; the call comes back as 403 Forbidden.